**I'm not in finance, I just have a company card and a pile of receipts. Is Payhawk's Claude plugin any use to someone like me?**

Yes. Payhawk's listing in the Claude marketplace describes a set of tasks that ordinary employees can do conversationally. You can submit expenses and reimbursements, and you can snap in receipts and let them auto-match. Mileage can be logged the same way. For cards, you can check balances and limits and request new cards. If you are waiting on something, you can also track where a payment or an approval stands. The plugin for Payhawk, a spend management platform, needs an active Payhawk account, and its write actions are limited to what you could already do in the Payhawk app.